`enable_file_checkpointing=True` is the Python Claude Agent SDK option, set on `ClaudeAgentOptions`, that turns on file checkpointing so file changes are tracked for rewinding. The TypeScript SDK spells the same option `enableFileCheckpointing: true` in the options object passed to `query()`.

```python
from claude_agent_sdk import ClaudeAgentOptions

options = ClaudeAgentOptions(enable_file_checkpointing=True)
```

```typescript
const opts = { enableFileCheckpointing: true };
```

Receiving the checkpoint UUIDs in the response stream requires a separate setting, the `replay-user-messages` extra argument.